# Rollout checklist: preparing a team for Claude Code 2.1.45

Use this list when moving a team to Claude Code 2.1.45 (February 17, 2026) from an older build. Each item names the release that introduced the behavior.

- [ ] **Confirm the version.** Each developer runs `claude --version`.

- [ ] **Document sign-in from the command line.** Version 2.1.41 (February 13, 2026) added `claude auth login`, `claude auth status` and `claude auth logout` as CLI subcommands. Put all three in the team's setup notes.

- [ ] **Announce the new model.** Claude Sonnet 4.6 became a supported model in 2.1.45.

- [ ] **Review directories passed with `--add-dir`.** That flag adds another directory to a session. From 2.1.45, Claude Code could read `enabledPlugins` and `extraKnownMarketplaces` from those directories, so check what the two keys contain in any folder the team adds.

- [ ] **Brief VS Code users on permissions.** The permission destination, meaning the choice among project, user and session, began to persist across sessions in 2.1.45. A developer's earlier selection carries into later sessions.

- [ ] **Validate managed settings.** Release 2.1.33 (February 6, 2026) started surfacing errors from invalid managed settings. A team arriving from an earlier version may see such errors for the first time, so correct the settings before the rollout.

- [ ] **Update the support guide for network failures.** API connection failures stopped reporting a generic "Connection error" in 2.1.33 and showed the specific cause, such as ECONNREFUSED or an SSL error. Ask developers to include that cause when they request help.